**Can one Managed Agent have the agent toolset and MCP tools together, or is it either/or?** I had the impression that I must pick one.

Both can appear in the same list, and the Field monitor quickstart for Claude Managed Agents is an example. The `tools` list in its `agent.md` frontmatter has two entries:

```yaml
tools:
  - type: agent_toolset_20260401
  - type: mcp_toolset
    mcp_server_name: notion
```

The first entry is `agent_toolset_20260401`, written with a `type` key and nothing else. The second is an `mcp_toolset`, which names an MCP server in `mcp_server_name`. Here that server is `notion`, declared separately under `mcp_servers` with the URL `https://mcp.notion.com/mcp`. Field monitor's prompt ends by writing its digest page to Notion.